Bitcoin moved sharply overnight, and Kwame, an editor at a business newsletter, has to brief his writers by nine. He wants a summary of the day and a closer look at the move, and he checks what the CoinMarketCap plugin for Claude offers beyond raw quotes.

The plugin's tool list in the Claude marketplace includes seven names for overviews, analysis and attribution:

```
daily_market_overview
perp_contract_analysis
btc_deep_analysis
altcoin_deep_analysis
majors_deep_analysis
btc_price_move_attribution
altcoin_price_move_attribution
```

Judging by name, `daily_market_overview`, `btc_deep_analysis` and `btc_price_move_attribution` fit Kwame's morning best. The names also show a pattern: deep analysis appears three times, for `btc`, `altcoin` and `majors`, and price move attribution appears twice, for `btc` and `altcoin`. The CoinMarketCap listing names these tools without describing each one individually.